**Caps on Red Team Access and Specialized Access in Claude Enterprise**

Red Team Access and Specialized Access, the two higher tiers of the Cyber Verification Program (CVP), each have a cap on how many people can hold them. In Claude Enterprise, an assignment that goes over the cap turns that access off for everyone, not only for the people added last. Access stays off until the organization is back within the cap. The Owner or Primary Owner should therefore check the total before selecting "Give access" in Organization settings > Programs.